On Amazon Bedrock, the Messages API is the only API listed for threshold compaction, a beta feature that has the API summarize older turns at a token trigger. Supported models are Claude Fable 5.1 and 5, Claude Mythos 5.1 and 5, Claude Opus 5.5, 5, 4.8 and 4.7, Claude Sonnet 5.5 and 5, and Claude Haiku 5.5. The separate Amazon Bedrock (bedrock-runtime) platform has a different list.